**No closing turn when the session itself goes away**

Waiting for the agent to comment on a finished workflow run only makes sense while the session lives. If a run in Claude Managed Agents (beta) ends because its session was archived or terminated, the agent gets no ending notice (the server's word that a dynamic workflow run is over) and takes no turn on the run. The event to watch for in that case is `session.status_terminated`.